**Q: When rotating a mounted repo's GitHub token in Claude Managed Agents (Java), do I resend the URL and mount path too? And which ID goes where?**

Anthropic's Java example for this beta call sets just two values on the params, the session ID and the new token, and repeats neither the URL nor the mount path. The two IDs go in different places. The resource ID, which identifies the mounted repository, is the first argument of `resources().update(...)`. The session ID goes inside the params, through `.sessionId(session.id())` on `ResourceUpdateParams.builder()`.

```java
client.beta().sessions().resources().update(
    repoResourceId,                       // resource ID
    ResourceUpdateParams.builder()
        .sessionId(session.id())          // session ID
        .authorizationToken("ghp_your_new_github_token")
        .build());
```

You get `repoResourceId` by listing the session's resources with `client.beta().sessions().resources().list(session.id())`.